To tell a self-hosted Claude Managed Agents server about the authorization server that protects an MCP server, supply its issuer URL, the `urls` it goes with, and a client ID when it demands a client. Keycloak users put the full URL of a single MCP server in `urls`. These values for beta workload authorization grants go in the settings file under `agent_identity.wag.authorization_servers`; this example includes a client.

```yaml
agent_identity:
  wag:
    authorization_servers:
      - issuer: https://login.example.com
        client_id: cma-deployment-1
        urls:
          - https://mcp.example.com/tickets
```